**Q: Our team drafted a long `SKILL.md` covering every edge case we could brainstorm for a Claude Agent Skill. Tests come last, once the docs are done, right?**

That order is backwards. For an Agent Skill (instructions in a `SKILL.md` file that Claude reads when the Skill becomes relevant), Anthropic recommends creating evaluations before writing extensive documentation.

Brainstormed edge cases are guesses about what Claude will need. Some describe imagined problems, and others anticipate requirements that might never materialize. Evaluations built first tie the Skill to actual problems: run Claude on representative tasks without the Skill, record the specific failures, and turn them into test scenarios. After that, write just enough content to address those gaps and pass the evaluations.